When a search for brand materials has low coverage, it can be extended to more platforms or run at greater depth. In the Brand Voice plugin's `discover-brand` skill, that option is labeled "Expand search". Keeping a copy of the findings is handled by a separate option: the discovery report can go into Notion or into a local file, a choice the skill calls "Save report". Claude offers both after presenting the report.